**Decision guide: which Claude Code permission mode fits the job?**

A permission mode controls what Claude does in a Claude Code session without a permission prompt. The descriptions below apply to sessions on your computer.

**Is the work sensitive or the code unfamiliar?** Pick Manual mode (config value `default`). Only file reads inside your working directories and actions such as starting a subagent go ahead unprompted. Most edits, shell commands, and network access wait for you.

**Do you want to study a codebase before touching it?** Pick `plan`. Reads run freely, and so do commands that the auto mode classifier, a model that reviews actions, examines and approves.

**Are you iterating on code that you review as you go?** Pick `acceptEdits`. Reads, file edits, and common filesystem commands such as `mkdir`, `touch`, `mv`, and `cp` need no approval.

**Is the task long, or are prompts wearing you down?** Pick `auto`. Everything runs under background safety checks, with the classifier model reviewing actions instead of you.

**Is this a locked-down CI job or script?** Pick `dontAsk`. File reads inside your working directories and pre-approved tools run, and a call that would otherwise prompt is denied. One exception is that a mod you installed can still approve some of those calls.

**Is Claude Code inside an isolated container or VM?** Only then consider `bypassPermissions`. It runs everything without asking, with a few exceptions, and your deny rules stay in force.

The last two are easy to confuse because both suit unattended work. They point in opposite directions: `dontAsk` refuses what you haven't pre-approved, while `bypassPermissions` lets nearly everything through.